**Saved Opus 5.5 and Sonnet 5.5 picks after Claude Code 2.1.354**

Claude Code 2.1.354 moved Opus 5.5 and Sonnet 5.5 picks saved to a user's account over to 5.6. On Enterprise this happens once an admin allows it. Model IDs written in settings stay as they are. This command goes back to the older Opus:

```
/model claude-opus-5-5
```

Effort starts at medium on Opus 5.6 and Sonnet 5.6. An effort level or auto-compact window saved for Opus 5.5 or Sonnet 5.5 doesn't carry over, so it has to be set again with `/effort` or `/autocompact`.